A site reliability engineer is estimating how long a plugin-review job might run, and a colleague asks her which AI model does the reviewing.

For the `scan-plugins` action in anthropics/claude-plugins-community, the `model` input sets the model that reviews each plugin, and it defaults to `claude-opus-4-8`. The `scan-timeout-secs` input defaults to `300`.

That timeout applies to each request, not to each plugin, and a large plugin takes several requests. A plugin with at most 1.5 MB of text goes in one request, while a larger one is sent in up to 40 parts of at most 1 MB. Her estimate therefore has to allow for several 300-second limits on a big plugin. An entry that times out is listed as "not assessed".

Written out, the defaults look like this:

```yaml
        with:
          model: claude-opus-4-8
          scan-timeout-secs: 300
```